**Preflight checklist for `/steward` in Claude Code**

Typing `/steward` asks Claude to start a watch, its ongoing work on a pull request that's already open. A watch also starts after `/ship`'s review. Each unmet item below keeps the watch from starting.

**How the session was launched**

- [ ] `claude` was started directly. Launching it through `npx` or a package script can leave a folder inside the checkout on `PATH`, and a watch doesn't start while `PATH` holds such a folder.
- [ ] No Python virtual environment that lives in the checkout is active. If one is, run `deactivate` in your shell, then start `claude` directly.
- [ ] The session isn't a background one. If you see `this session runs in the background`, open a new terminal in the checkout that holds the branch, run `claude`, and type `/steward` in that session.
- [ ] The session isn't in `bypassPermissions` mode. If it is, switch to a permission mode other than plan mode.

**The state of the branch and pull request**

- [ ] This session has the pull request's branch checked out. Check it out if it doesn't.
- [ ] On GitHub, the branch already has a pull request. `/steward` won't open one for you.
- [ ] The pull request has no PR Steward label, for example `claude-pr-steward-watching`. When such a label is present and you want the pull request for your own session, stop PR Steward and pull the branch.